Because California uses CACI, New York uses NYPJI, the federal circuits have their own pattern charges and states have their own variations, the pattern jury instruction behind an element chart depends on where the case sits. Patent work has the same problem, as Patent Local Rules vary across N.D. Cal., E.D. Tex., D. Del., the ITC and the PTAB. For that reason Claude is directed to ask for state and court at intake and to flag which rules control, under the `/claim-chart` skill in Anthropic's claude-for-legal repository.